A head of platform engineering has watched a small pilot team get good results from an AI coding assistant. His leadership now asks whether any company has taken such a tool beyond a pilot and across its engineering organization.

He can point to Notion. The page for the claude.com webinar "Building with Claude Code: Inside Notion's AI development workflow" describes how Notion's engineering teams deployed Claude Code across their organization, with the aim of accelerating development workflows. When he briefs leadership, he should present this as the webinar page's account of Notion's deployment. To see what the deployment looked like in practice, he can watch the on-demand recording, which lists "How Notion engineers use Claude Code in their daily workflows" among its topics and features Notion software engineers Ben Kraft and Sharabesh Ramesh.